Batch correction removes technical batch effects from single-cell data while preserving biology. The scverse quality control guidelines of the single-cell-rna-qc skill, in Anthropic's bio-research plugin, recommend it when integrating data from multiple batches or experiments. Harmony, scVI and ComBat are the three tools that the guidelines name. The step is listed as an advanced consideration and is not part of the skill's own workflow.